The operations screen of a car-rental firm charts failed agent calls by bare status number, and the staff keep asking what each bar means. The developer wants a readable label per bar. Claude Managed Agents (beta) already supplies one: every error body holds an inner `error.type` that corresponds to the HTTP status.

| Status | `error.type` |
|---|---|
| 400 | `invalid_request_error` |
| 401 | `authentication_error` |
| 403 | `permission_error` |
| 404 | `not_found_error` |
| 409 | `conflict_error` |
| 413 | `request_too_large` |
| 429 | `rate_limit_error` |
| 500 | `api_error` |
| 529 | `overloaded_error` |

The label must come from the `type` nested inside the `error` object, because the top-level `type` of the body just says `"error"`. One name breaks the pattern: the 413 type is `request_too_large`, with no `_error` ending, so a filter on that suffix would drop it from the chart.